**Glossary of literal values in the Managed Agents Sessions API**

Several short literal values in the beta Managed Agents API look alike but belong to different types.

**`"agent.message"`** is one of the two values of `BetaManagedAgentsDeltaType`.

**`"agent.thinking"`** is the other value of `BetaManagedAgentsDeltaType`. The type is defined as follows, with no third option:

```
BetaManagedAgentsDeltaType = "agent.message" or "agent.thinking"
```

**`self`** is one kind of entry in a multiagent roster, represented by `BetaManagedAgentsMultiagentSelfParams`. The roster entry type allows four alternatives in all:

```
BetaManagedAgentsMultiagentRosterEntryParams = string or BetaManagedAgentsAgentParams or BetaManagedAgentsMultiagentSelfParams or BetaManagedAgentsAdvisorParams
```

In that definition, the plain `string` is an agent ID, `BetaManagedAgentsAgentParams` is a versioned agent reference, and `BetaManagedAgentsAdvisorParams` is an advisor.

**`"advisor"`** is the `type` of a `BetaManagedAgentsAdvisor`, a platform advisor roster entry. The entry stands for a model that the primary thread of a session may consult in the middle of a turn. Its `model` field is a string containing the advisor model id.

**`define_outcome`** is the name of an event, not of a roster entry or a delta type. The event defines an outcome, and `BetaManagedAgentsOutcomeEvaluationResource` carries the evaluation state of one outcome defined that way.